Marta runs a bike repair shop, and her booking app uses Claude on Claude Platform to draft replies to customer messages. She wants the drafts to read the way she writes, which is brisk and a little dry. Every time she tries to describe that voice in the prompt, the words fail her.

Adding examples to the prompt fits this problem. A few real replies show Claude the format and tone she wants, which helps most when a style is hard to put into words. It works like handing over an inbox before a vacation: a coworker matches your writing more easily after reading a few sent emails than after hearing a description.

Marta picks several customer messages she has already answered and puts each one in the prompt together with the reply she sent.